`"defer"` became a supported value of `PreToolUseHookSpecificOutput.permissionDecision`, the decision a PreToolUse hook returns, in version 0.1.74 of the Claude Agent SDK for Python. The same release added the `DeferredToolUse` dataclass, which appears on `ResultMessage.deferred_tool_use`. Together, the decision value and the dataclass brought the Python SDK to parity with the deferred tool use round trip in the TypeScript SDK.

```python
def deferred(result: ResultMessage):
    return result.deferred_tool_use
```